`--scope project` on `claude plugin install` is how a Claude Code plugin gets shared with everyone who clones a project. Run the install with that scope, then commit `.claude/settings.json`.

```bash
claude plugin install formatter@my-marketplace --scope project
```

The commit doesn't finish the job. Each person still has to add the marketplace and run the same command in their own clone.